A genealogy site uses Claude Haiku 4.5 to turn family letters into narratives, and the lead developer must justify an upgrade to a skeptical finance colleague who assumes newer means pricier.

The side-by-side with Claude Haiku 5.5, the current Haiku model, makes the case:

| | Claude Haiku 4.5 | Claude Haiku 5.5 |
| :---- | :---- | :---- |
| Context window | 200K | 1M |
| Max output | 64K | 128K |
| Input / output per MTok | $1 / $5 | From $0.10 / $0.50 |
| Thinking | Extended | Adaptive |
| Default effort | Not supported | `medium` |
| Reliable knowledge cutoff | Feb 2025 | Jun 2026 |

The word "from" matters: $0.10 / $0.50 is a starting price, so the budget should use the full price list. The thinking change also touches code, as Claude Haiku 4.5 relies on a manual `budget_tokens` value while Claude Haiku 5.5 decides how much to think, steered by effort.